**Q: My MCP server already verifies that client credentials tokens are valid and meant for it. Is that everything, auth-wise?**

There is a second required check: scopes. An MCP server that accepts tokens issued under the OAuth Client Credentials extension (`io.modelcontextprotocol/oauth-client-credentials`) must also make sure the token includes the scopes that the requested operation requires. A token can be valid and have the right audience, yet still lack the permission needed for what the caller is asking to do. The server's job therefore has two mandatory parts: validate the token and its audience on each request, and confirm that the token carries the required scopes for that particular operation.